**Where to learn what Anthropic does with organization feedback data**

Before changing the "Rate chats" setting, which governs whether members can send thumbs up / thumbs down feedback to Anthropic, a Primary Owner or Owner of a Claude Team or Enterprise plan may want to know how that feedback data is collected, used, and stored. Anthropic covers those points in its Privacy Center. The article to read there is titled "How long do you store my organization's data?"